A reviewer at a software company goes looking for last Tuesday's requests from an internal SQL-writing assistant and finds no record to read. The workspace uses Enterprise Frontier Safeguards (EFS), which is in beta on Claude Platform, and it turns out the Compliance API was off when those requests were sent.

Transcripts, which Anthropic sends for a team to read, depend on the Compliance API. A request made while it is off gets no Transcript, so the team has nothing to review for that request later.

The remedy is preventive. Before the first request goes to an EFS workspace, an admin confirms that the Compliance API is on. It then has to remain on for as long as the workspace receives traffic, so that later requests have Transcripts.